**`client_secret is missing`**

`client_secret is missing` is an example of a token endpoint error that Claude Desktop records in `main.log` when signing a user in to a managed MCP server. The browser step succeeds first, and the connection fails afterward. It means the server's entry has a **Client ID**, but the identity provider also requires that client's secret. Add the secret to the entry, in **Client secret** or **Client secret helper script**, and fill in **Authorization server** as well.